Deeper insight into code structure, types and potential issues is what Claude gets from a language server running in the background, according to a Claude marketplace listing. That server is ElixirLS. After installation, working with Elixir files in Claude Code is enough to trigger the plugin that integrates it, because activation is automatic. The plugin is Elixir LS (`elixir-ls-lsp`).